The pitch-deck skill in Anthropic's financial-services GitHub repository specifies styling for two special rows in the PowerPoint tables Claude creates for investment banking decks. The header row uses bold text in white or another contrasting color, on a background shaded with the template's brand color. A consensus or total row also uses bold text, and it is set apart with a separator line above it and distinct background shading.